A freelance developer named Tomasz is adding Zoom Virtual Agent to a gym chain's Android app. He has an empty project screen and one question: what has to be set up at the very start?

The virtual-agent skill in the Zoom plugin, part of Anthropic's knowledge-work-plugins repository on GitHub, answers this with the opening two steps of its Android WebView lifecycle. Step one is to build an intent, and that intent carries the URL and the policy flags. Step two is to configure the WebView, the embedded browser view, with `JavaScriptEnabled`. Multi-window support belongs to the same step but is marked optional, so Tomasz can include it or leave it out.

These two come first in a seven-step sequence. Injecting the user context config and the bridge script are steps three and four, and they follow once the WebView is configured.